**Briefing for Reviewers of a Draft Safety Assessments Section**

This briefing supports anyone checking a draft protocol against Section 8.2 (Safety and Other Assessments) of the FDA clinical protocol template, which the clinical-trial-protocol skill in the anthropics/healthcare repository includes for Phase 2 and 3 trials.

**Coverage.** The template offers ten categories to include as applicable, so a draft need not contain all of them. They are physical examination, vital signs, electrocardiograms (EKGs), radiographic or other imaging, biological specimen collection and laboratory evaluations, special assays or procedures, counseling procedures (with any dietary or activity considerations), study intervention adherence, questionnaires or other patient-reported outcome instruments such as a daily diary, and adverse events.

**Examination and vital signs.** Look for a discussion of what a targeted physical examination consists of, where one is appropriate. For vital signs such as temperature, pulse, respirations and blood pressure, the template's aim is that only essential data are collected, with any specific instructions on collection and interpretation.

**Imaging.** The draft should state the specific imaging required and, as appropriate, what specialized imaging needs. Equipment specifications and directions for standardized performance may sit in the study's MOP or a separate SOP, the companion documents for procedural detail.

**Laboratory work.** Check for test components and the estimated volume and type of specimens per test. Methods should permit longitudinal and cross-sectional comparison, for instance through one consistent method or a single central laboratory across sites. With several laboratories, each one's evaluations are specified.

**Cross-references and follow-up.** Adherence may be handled by pointing to Section 6.4, Study Intervention Compliance. The adverse event entry needs provisions for following up ongoing adverse events and serious adverse events (AEs/SAEs). A discussion of study-specific results that participants will receive, such as imaging or laboratory evaluations, should also appear.